**Q: Our trial leans heavily on scans. What does Anthropic's clinical-trial-protocol skill have the protocol spell out for imaging?**

Imaging belongs to Section 8.2 of the protocol that the skill generates. The text states the modality (CT, MRI, PET, X-ray or ultrasound) and the anatomical coverage, such as chest/abdomen/pelvis or brain. It gives acquisition specifications, including contrast versus non-contrast and slice thickness, with timing set by the Schedule of Activities. Assessment criteria are RECIST v1.1, modified RECIST or WHO criteria. Central imaging review serves as quality control if applicable. Images are stored in PACS, a picture archiving system, in DICOM format.